Weeks after launching a warehouse-inventory agent on Kubernetes, a developer tries to change one setting on the server. The first install went smoothly, yet `helm upgrade` is now refused, although the version hasn't changed.

This is how the `cma-server` chart for self-hosted Claude Managed Agents behaves without a `release` value. The install works, so the omission is easy to miss, but the chart refuses any later `helm upgrade`, including one that only adjusts a setting.

The line belongs at the top level of `cma-server-values.yaml`, and it should be there from the first install. Its value is the version used as the tag when the images were built, which is the version in the release archive's name after the `v`:

```yaml
release: 1.2.3
```

The sandboxes chart has the same rule, so the line is also copied into its values file, `cma-values.yaml`.